**Project memory and context in a Claude Code project**

Project memory is where you put anything Claude should remember in a Claude Code project. It matters because the project conversation doesn't work from its full history. It draws on recent messages, recent threads, and project memory. Threads, the sessions Claude starts for each task, compact their context automatically. A thread that still outgrows its context shows the message "Claude ran out of context on this turn". Projects are in public beta on Pro, Max, Ultra, Team, and Enterprise plans.